**Which platforms can we use Claude on under HIPAA readiness? Just the direct API?**

There are four. HIPAA readiness is Anthropic's arrangement for organizations that handle protected health information (PHI), and it reaches these platforms:

- **Claude API (`api.anthropic.com`):** It applies to eligible features listed in Anthropic's feature eligibility table.
- **Claude Platform on AWS:** It applies to the eligible features that this platform supports.
- **Claude Models on Google Cloud (Anthropic managed):** It likewise applies to the eligible features supported there.
- **Claude in Microsoft Foundry:** This is an eligible service when you meet the HIPAA readiness requirements for Microsoft Foundry.

Watch the similar names. Amazon Bedrock and Claude Models on Google Cloud (Google managed) are partner-operated and not covered, so consult their own compliance documentation.